After live output was switched on in a podcast-research tool, its history panel broke. The panel expected a finished reply on every pass through the loop and now receives something else. The backend is Python, a companion bot is TypeScript, and both use the Claude SDK tool runner (beta), which executes Claude's tool calls automatically.

With streaming enabled, each iteration in these two SDKs returns a `BetaMessageStream`, an object you iterate for events. The same object supplies the accumulated message for that turn, so nothing has to be reassembled by hand. The method name differs by language.

Python, with `stream=True`:

```python
for message_stream in runner:
    print(message_stream.get_final_message())
```

TypeScript, with `stream: true`, where the call is awaited:

```typescript
for await (const messageStream of runner) {
  console.log(await messageStream.finalMessage());
}
```

Feeding those results to the history panel restores it.